**Same kind of endpoint, different beta by platform**

Memory store code written for the Claude API sends `agent-memory-2026-07-22` as its beta header, the value that opts a request into that beta API. Moving the code to Claude Managed Agents for Amazon Bedrock changes which value applies. The memory-specific name is the Claude API's requirement, while the memory store endpoints of the Amazon Bedrock offering take `managed-agents-2026-04-01` instead.